An organization that wants all of its Claude users to sign in again after a fixed period, whether or not they have been actively using Claude, can set a maximum session length. These session duration controls appear under the name "Shortened session length." Console Admins can turn them on, and so can Enterprise plan Owners, Primary Owners, and members with a custom role in which Identity & Access is set to "Can manage."